A mobile developer keeps sending earlier Claude Code conversations off to run unattended by adding `--continue` to `claude --bg`. Each time he ends up with a new session ID rather than the original conversation.

That is the expected behavior. `--bg` starts a background session, listed in agent view (`claude agents`, in research preview). Combined with `--continue`, a bare `--resume`, or `--resume` with a name or file path, it always starts a copy under a new ID.

Continuing in place requires the full session ID:

```bash
claude --resume 1f0e2c9a-6d0b-4c11-9f39-2a77c1d4e8b5 --bg "pick up where you left off and finish the migration"
```

On v2.1.257 or later, that form either keeps the same ID or starts a copy and prints a `note:` line saying why. When a copy is what he wants, adding `--fork-session` starts one on purpose, without the note.